`CMA_INFERENCE__CREDENTIALS__ENV__VAR`, written `inference.credentials.env.var` in the settings file, points a self-hosted Claude Managed Agents server at its model gateway key. Its value is the name of another environment variable, and that other variable contains the key. The setting is required, with no default, when `inference.provider` is `gateway` and `inference.credentials.supplier` is `env`, the supplier for one long-lived key.

```yaml
inference:
  provider: gateway
  credentials:
    supplier: env
    env:
      var: MODEL_GATEWAY_KEY
```

In this example, `MODEL_GATEWAY_KEY` is a name you chose, and the key itself goes in that variable in the server's environment.